Users of an HR handbook assistant tell Farah that one answer about vacation days was incomplete. She investigates and finds that her application sent Claude the passage on the general rule, while an exception written elsewhere in the handbook never made it into the prompt.

Farah has met a known challenge of Retrieval Augmented Generation (RAG), the technique of splitting documents into chunks and including only the most relevant ones in a prompt. The chunks that get included might lack some of the context Claude needs to answer. Since Claude has no knowledge of what a private document contains, it depends on what the Claude API prompt supplies. The parts of RAG that determine this are how the handbook is chunked and how the search mechanism picks relevant chunks.